**`prefix_mismatch_behavior` and requests that switch models**

`prefix_mismatch_behavior` on the Claude API has two modes, `"error"` and `"drop_block"`, and as of 2026-09-03 neither one fails a request over a mid-conversation model switch. Four patterns all return 200 in both modes: an upgrade, a downgrade, a round trip back to the original model, and a downgrade combined with an edit. This was observed on the Claude API with `claude-opus-5`, `claude-opus-5-5`, `claude-fable-5` and `claude-fable-5-1`, in conversations that replay `thinking` blocks from earlier turns.